Lena maintains a warehouse-inventory assistant written in Python on the Claude Agent SDK. She wants some of her own code to run at predictable moments in the agent's work, and her first idea is to wrap the SDK calls in hand-written glue.

Hooks cover this. A hook is a Python callback that the SDK fires automatically on a fixed lifecycle event, with no decision from the model involved. The events include `UserPromptSubmit`, `PreToolUse`, `PostToolUse` and `Stop`, and there are others beyond these four.

Lena passes a `hooks` value in `ClaudeAgentOptions`, keyed by event name. Anthropic's Agent SDK workshop shows the shape for `UserPromptSubmit`, the event that fires every time a user message is about to be sent to the model:

```python
hooks = {"UserPromptSubmit": [memory_hook]}
```

The hook itself is an async function with a specific signature, wrapped in `HookMatcher`.